**Q: I've always assumed one well-written prompt can cover anything. I'm making a social media tool where Claude writes video scripts from a topic. Why would I need more than one prompt?**

Because very different request types call for very different output, and a single generic prompt can't handle them all effectively. Take two topics your users might enter. "Programming" calls for educational content with clear explanations and definitions. "Surfing" works better as an entertainment script that emphasizes excitement and visual appeal. Routing workflows exist for this situation: you have Claude categorize the topic first, then generate the script with a prompt specialized for that category, so the programming video teaches and the surfing video entertains.